**Q: Short version please. What principles does Claude Academy give for good AI Fluency assignments?**

There are three, and they come from the lesson "Designing assignments for AI Fluency" in Claude Academy's Teaching AI Fluency course: authenticity, iteration, and pedagogical transparency. Authenticity asks that the assignment resemble how people collaborate with AI in the real world. Iteration asks that students get chances to refine their work so that their growth shows. Pedagogical transparency asks that you be clear that the collaboration process is being assessed along with the outputs. The lesson's key takeaways list these three as what effective AI Fluency assignments emphasize.